**Q: I'm writing a conformance scenario for an MCP feature that isn't in any released spec yet. There's no dated version for it, so which version do I point the test at?**

Point it at the draft. Under SEP-2484, the Model Context Protocol process proposal created on 2026-03-27, a new scenario targets the draft spec-version tag that the conformance repository uses for the upcoming release. The draft tag is not permanent: once that version of the specification ships, the scenario's tag is switched from the draft tag to the dated version, and that switch happens within the normal release process. Keep in mind that the harness and the SDK being tested both need to accept the draft tag as a negotiable protocol version for the new requirements to be exercised.